**I'm designing the metadata for our Claude eval cases. Should anything be recorded about the expected answers themselves?**

Record where they came from. Ask whoever produced the ground truth (the expected answers the grader treats as correct) and store the result as a tag with one of three values: human-written, human-verified, or a model's outputs. For the third value, also note which model produced them.

The model name matters when you compare systems later. Scoring by match against a model's outputs rewards imitating that model, and model A's outputs must never serve as gold when the question is A versus B. The tag tells you whether that rule applies to a given comparison.